`$server` is the shell variable holding the name of the server's Deployment in a Kubernetes restore of self-hosted Claude Managed Agents, and it selects what gets port-forwarded when you correct restored records:

```bash
server=$(kubectl -n cma-server get deployment -l anthropic.com/role=server -o jsonpath='{.items[*].metadata.name}')
kubectl -n cma-server port-forward --address 127.0.0.1 svc/$server 8400:8400
```

Leave the port-forward running in its terminal. Open a second terminal, point your client at your server there, and use that terminal for the record corrections and the steps that follow.